**We grouped January 2027 costs by project, and a chunk sits in rows with no project. Will it get sorted later?**

That usage stays where it is. Reports from Claude Platform's usage and cost analytics API (beta) keep unassigned usage in the rows with no project unless it's from before December 15, 2026 (UTC), and January 2027 is after that date.

Two kinds of usage can have no project when they occur. One is usage in some sessions, such as a Cowork session started on claude.ai or a chat in Chat and Cowork unified, which brings Cowork's features into claude.ai chat. The other is usage from before a session was added to a project.